One clock stops when a support ticket is assigned, and another stops when it is resolved. Teams evaluating a Claude-based router can watch both. The shorter span is often below 5 minutes on average in the best systems, and LLM (large language model) implementations can make it near-instantaneous. For the longer span, a frequent goal is less than 24 hours on non-critical issues, but industry and complexity cause wide variation. The short one is time-to-assignment, and the long one is average handling time.